**We already run a Kubernetes cluster. How do we host Claude agent sandboxes on it?**

Use the Helm chart that is provided for running sandboxes on Kubernetes. That is the route for Kubernetes with self-hosted sandboxes in Claude Managed Agents, a beta feature that requires the `managed-agents-2026-04-01` header.

Self-hosting moves the agent's tool execution out of Anthropic-managed cloud sandboxes and into infrastructure you control, here your cluster. Anthropic keeps running the agent itself, so tool inputs and outputs still flow to Anthropic's side for the model to decide its next step. The Helm chart is also one of the ways to launch one sandbox per session, alongside a spawn script and the SDK poller.